A CIO counted dozens of small bots scattered across departments, had no single view of their activity, and could not say what would happen if one went wrong.

Arnab Bose, Asana's Chief Product Officer, said in Anthropic's Q&A that this concern, often called agent sprawl, came up in nearly every early enterprise conversation. Three principles shaped Asana AI Teammates in response. First, admins control whether users can access AI Teammates, and users control which ones are active, what they access and what actions they take. Second, every action is recorded in task history, so it is visible and auditable. Third, customer data is never used to train models, which is why Bose said companies don't need new governance policies to use AI Teammates.